A Python provisioning job at an esports match-recap writer needs one more step: record a league's own S3 bucket and log the outcome.

For Enterprise Frontier Safeguards (EFS) on Claude Platform, the Python SDK registers the bucket through the Admin API:

```python
client = anthropic.Anthropic()

storage = client.beta.organization.external_storage.create(
    display_name="Example Co retention",
    user_profile_id="uprof_011CZkZCu8hGbp5mYRQgUmz9",
    provider_config={
        "type": "aws",
        "account_id": "444455556666",
        "bucket_name": "exampleco-claude-retention",
        "region": "us-east-1",
    },
)

print(f"id: {storage.id}")
print(f"status: {storage.status.type}")
```

The league supplies the AWS account ID, new bucket name and region for `provider_config`. `user_profile_id` is the league's user profile ID, which can't be added later; without it, other customers' data can end up in the bucket. The job logs `storage.id` and `storage.status.type`. During the beta, the team talks to its Anthropic account team before attaching the bucket.